**A pipeline that has an API key but can't start a session**

Priya maintains a build pipeline for a logistics company. Her test job should start a Claude Code session on the team's own runner image and then send it a follow-up message. She planned to use the `sk-ant-xxxxx` key that already sits in the pipeline's secrets.

That key won't work. In Claude Code, `claude -p ... --environment` creates a cloud session in a self-hosted environment (public beta on Team and Enterprise plans), and `claude -p ... --cloud` posts to an existing session. Both calls authenticate with a claude.ai OAuth token, and neither accepts an API key. Priya has to sign in with a claude.ai account by running `claude auth login` on the machine that executes these calls:

```bash
claude -p "$TURN1" --environment "$CLAUDE_TEST_ENVIRONMENT_ID" --output-format json < /dev/null
claude -p "$TURN2" --cloud "$SESSION_ID" --output-format json < /dev/null
```